A fleet-maintenance platform streams long inspection checklists from Claude and keeps one dictionary of text buffers for the whole turn. When a checklist needs a second request to finish, the brake section ends up glued onto the introduction.

The cause is block numbering. In Resumable Messages (beta, header `resumption-2026-10-08`), each streamed response starts at `index` 0, so the same number refers to different blocks in different responses. The client should build each response's blocks separately, from every delta, including those marked `"replayed": true`. A Python sketch for text deltas:

```python
buffers = {}  # new for each response
for event in events:
    if event["type"] == "content_block_delta":
        i = event["index"]
        buffers[i] = buffers.get(i, "") + event["delta"]["text"]
    elif event["type"] == "content_block_stop" and event.get("incomplete"):
        buffers.pop(event["index"], None)
```

A block whose stop event says `"incomplete": true` stays out of `content`.